`webhooks-2026-10-07` is the beta header value for organization webhooks, the Claude API feature that sends events about your organization to a URL you register. Every Admin API request under `/v1/organizations/webhooks` has to carry it in this form:

```
anthropic-beta: webhooks-2026-10-07
```

The requirement covers listing, creating, getting, updating, deleting, and replacing a signing secret. Leaving the header off gets a `404` response, not a `400`. The SDK and the CLI add the header for you.